**Q: So Claude Code's auto mode blocked something under one of those big policy names, but I checked and it was exactly what I wanted Claude to do. What are my options?**

Give the classifier, the check that reviews tool calls in auto mode, more context. The right form depends on how far the approval should reach:

- **One call:** tell Claude to do it, naming the action and its target.
- **A destination you trust**, such as a package registry: add it to `autoMode.environment`.
- **A routine action you want allowed from now on:** describe it in an `autoMode.allow` entry, and include `"$defaults"` in that list to keep the built-in rules.

This applies to policy denials such as `[Destructive or Unwanted Actions]` or `[Unsanctioned Communication]`. After adding either kind of entry, ask Claude to retry so the call gets checked again.